**New to Mac development here. The Zoom Video SDK framework isn't loading in my app and I don't know what to inspect. Any pointers?**

The Zoom plugin, a Claude plugin kept under `partner-built/zoom-plugin` in Anthropic's `knowledge-work-plugins` GitHub repository, has a macOS troubleshooting guide for the Video SDK with a heading for exactly this: "Framework/load issues". It suggests two checks.

Start in Xcode. Open your app's target and validate its embed/sign settings. After that, turn to compatibility, which the guide splits into two things to check: the architecture and the minimum macOS version. Those settings and those two compatibility points are what the Zoom plugin's guide recommends for diagnosing framework or load problems on macOS.